**Copying a call and putting the wrong ID first**

An aquarium's developer has working Python code that lists Claude's host rules. To fetch just one rule, she copies the line, changes the method name, and leaves the group's ID in first position. A reviewer flags the argument order.

The rules are domain entries in a Claude Tag Bundle, and the Python SDK's methods place the IDs differently. `create` and `list` take the Bundle's `capp_` ID as the first positional argument. `retrieve`, which reads one entry, takes the entry's `apr_` ID positionally and the Bundle ID as the `bundle_id` keyword:

```python
client = anthropic.Anthropic()

entries = client.beta.organization.claude_tag.bundles.domains.list(
    "capp_011CZkZjLP1cWxj5EtMmdgbq"
)

domain = client.beta.organization.claude_tag.bundles.domains.retrieve(
    "apr_01Tk7mWb4XcQ9dF2yLs8Vn3e",
    bundle_id="capp_011CZkZjLP1cWxj5EtMmdgbq",
)

print(domain.match.hosts)
```

These methods belong to the Claude Tag API, which is in beta and available to Claude Enterprise organizations only.